**Finding out what admins and members did in Claude Enterprise**

A reviewer who wants to know which action an admin or member took, and when, needs event metadata rather than conversation text. Claude Enterprise keeps such events, without prompts or completions, and the Compliance API delivers them next to the conversation record, so the reviewer can collect both from one place. These event records are the audit logs.